An issuer registration, a service account and a federation rule together let SPIFFE-identified workloads reach the Claude API through Workload Identity Federation. A platform engineer can supply the values for these resources through the Admin API, or let the Claude Console build them step by step. The Console route begins at `platform.claude.com/keys/workload-identity`, the Workload identity page: click **Connect workload**, then choose **Custom OIDC** to start the wizard that walks through all three.